**Import sessions only** is the Claude Desktop import option meant for a zip file someone else made. Choosing it for your own export in Claude for Government brings sessions but not data such as memory, skills, and project files. If you still have the zip file, remove the import named **Claude Desktop export**; this also deletes anything you added to the imported sessions since. Then import the same file and click **Import as my own**. If you skip the removal, the other data still arrives, but conversations or projects from the Claude for Government Web import can appear twice.